One constant named `TIMEOUT` controls every pause in a solar installer's panel-layout assistant. The optimizer needs about 20 minutes, and no single value suits both kinds of pause.

Async tools on the Messages API involve two different pauses, and Anthropic's Python loop gives each its own limit. The first happens when Claude calls the `wait` tool and the application holds that call until a result arrives. The second happens after Claude ends its turn while a call is still running.

```python
MAX_WAIT_SECONDS = 600    # the longest single hold of a wait call
MAX_IDLE_SECONDS = 1800   # how long to keep going after Claude ends its turn

wait_tool = {"type": "wait_20261101", "name": "wait", "max_wait_seconds": MAX_WAIT_SECONDS}
```

The API tells Claude the `max_wait_seconds` value but measures no timeout, so the application has to enforce it. Set the idle limit longer than your slowest tool takes. For a 20-minute optimizer, 1800 seconds leaves room.